**`stateId` on Linear issues**

`stateId` is the input field that moves an issue to a workflow state, such as "In Progress" or "Done", in the Linear GraphQL API. Its value is the workflow state's UUID. The linear-api skill's reference in anthropics/claude-tag-plugins says to look that UUID up per team, using a query on the team's `states`:

```graphql
team { states { nodes { id name type } } }
```